The plant manager doesn't want the whole dashboard on his phone in the car park. He wants something brief that links to the full view.

Claude for Manufacturing's `morning-plant-pulse` skill renders a short Operations page. It is made after the dashboard is published, so that it can link to it:

```
python3 -I <this skill's folder>/scripts/render_short.py --out pulse-output [--full-page-url <url>]
```

The script writes `operations-short-<site>-<day>.html` beside the figures and checks its own output. If that check fails, it writes nothing at all, and the reply tells the user so. The short page is a separate page from the site's Operations Command Center dashboard and never replaces it. Its details are set out in the skill's `reference/short-page.md`.